Suppose an MCP server called by an agent in self-hosted Claude Managed Agents receives two values, a signed agent identity token and a vault credential, and echoes both in a tool result. The token is replaced by `[agent token removed]`, while the other value remains as written. The one left in place is the vault secret, because the Managed Agents server does not strip secrets stored in a vault from tool results, however plain the echo.